**Q: joinSession() returns success but onSessionJoin() never runs. Windows, Zoom Video SDK. What's the likeliest cause?**

A missing Windows message loop, which is the code that pulls messages from a thread's queue and dispatches them. The Zoom plugin for Claude, in anthropics/knowledge-work-plugins, has a Windows Video SDK troubleshooting guide that calls this the #1 cause of callbacks not firing, and your symptom is the one it lists: `joinSession()` reports success while `onSessionJoin()` stays silent. The same cause affects other callbacks, such as `onUserJoin`. If callbacks aren't firing, the guide says, "you're almost certainly missing the Windows message loop." Search your code for `PeekMessage` or `GetMessage` on the thread that calls `joinSession()`.